If an HTTP handler holds its response until an agent session has finished, the webhook delivery times out first. That mismatch matters for a self-hosted Claude Managed Agents worker woken by `session.status_run_started`, because servicing the queued work takes as long as the session run does. The fix is to detach the queue-emptying loop (the drain) from the request. A Go service starts a goroutine off `context.Background()`, a TypeScript service leaves the drain as a detached promise, and a Python service schedules it with `asyncio.create_task` instead of awaiting it.